# Planning meeting notes: adding Vaults, Deployments and Memory Stores to our agent

**Background.** Our service already creates agents and sessions in Claude Managed Agents through the Anthropic SDK. Next sprint it adopts three more features. Managed Agents is in beta and its features are enabled by beta headers, so we asked how much header work to schedule.

**Item 1: Vaults, Credentials, Deployments.** No ticket needed. All three are covered by `managed-agents-2026-04-01`, the header our agent and session calls already use. The SDK adds it to `client.beta.vaults.*`, `client.beta.deployments.*` and `client.beta.deployment_runs.*` with no code from us.

**Item 2: Memory Stores.** No ticket needed, with one caution. The SDK selects by namespace: `client.beta.memory_stores.*` receives `agent-memory-2026-07-22`, whereas `client.beta.{agents,environments,sessions,vaults,deployments,deployment_runs}.*` receives `managed-agents-2026-04-01`. One attendee suggested sending both values on memory store calls to be safe. We rejected this. On those endpoints the memory header substitutes for the general one, and sending the two together produces a 400.

**Item 3: anything we must set ourselves?** One case. A `client.beta.files.list` call filtered by `scope_id`, which lists a single session's files, needs `managed-agents-2026-04-01` passed explicitly. Apart from that call, SDK code normally leaves Managed Agents headers untouched.

**Item 4: checking session files from a terminal.** The on-call engineers use the `ant` CLI. The equivalent listing there also needs the beta named:

```bash
ant beta:files list --scope-id "$SESSION_ID" --beta managed-agents-2026-04-01
```

**Actions.** Add `betas: ["managed-agents-2026-04-01"]` to the session file listing. Save the `ant` command, including its `--beta` flag, in the on-call snippets. Keep manual headers off the memory store code.